`IDENTITY MISMATCH` is the status a dispatched read returns in the alts-brief skill of Anthropic's Claude for Financial Advisors plugin when it finds several candidates for a name or finds a different household. A read is a query of one platform, handed to a subagent. On receiving this status, Claude is told to show the candidates and ask the advisor which one is meant. The skill's rule is never to proceed on a name match alone, and because it reads no CRM, the matching takes place in those reads.